**Q: A friend at another company says Claude Code starts on a different model for her than it does for me. Is one of our installs broken?**

Probably neither is broken, because Claude Code has no single default model for everyone. The default depends on two things: how you signed in (with a Claude Enterprise seat or with an API key) and your organization's settings. Two people at different companies, or with different sign-in methods, can therefore start on different models. Run `/model` to see which one you are using and which others your account offers, and switch from there if you want a different one.